**I have working cURL requests and a client in another language for Claude Managed Agents. Can I translate the names one-to-one into Ruby?**

Don't count on it. Class, method, namespace and field names in the Anthropic Ruby SDK cannot be reliably inferred from cURL request shapes or from another language's SDK. One visible case: Ruby uses `system_:` and `send_(` with trailing underscores to avoid shadowing `Kernel#system` and `Kernel#send`. When you need a name, look it up in the Ruby SDK repository or the relevant docs page.

Managed Agents access in Ruby comes from the `anthropic` gem:

```bash
gem install anthropic
```

```ruby
require "anthropic"

client = Anthropic::Client.new
```

From there, the calls sit under `client.beta`, such as `client.beta.agents.create` and `client.beta.sessions.create`.